Clinics keep phoning a provider relations representative to ask for the reference number of an approved request and the dates it covers. He wants those details printed in the approval letter itself. His plan uses the Prior Authorization Review skill, a Claude Code skill in the anthropics/healthcare repository.

Approval letter templates in that skill have three placeholders of their own, which are replaced automatically when the letter is generated. `[AUTH_NUMBER]` holds the generated authorization number, for example PA-20251207-47392. `[VALID_FROM]` is the authorization start date and `[VALID_THROUGH]` is the authorization end date, both in MM/DD/YYYY format. He adds these lines to the approval template:

```
Authorization number: [AUTH_NUMBER]
Valid from [VALID_FROM] through [VALID_THROUGH]
```

The three placeholders are for approval letters only.